**Is INC-2038 in Anthropic's oncall-kit repo a real outage? It reads like an actual Slack thread.**

No. The file `test-fixtures/corpus/threads/INC-2038.md` in Anthropic's oncall-kit GitHub repository is invented test data, and its heading says so: `# INC-2038 — 2026-06-08 (FICTIONAL — test fixture)`. It imitates a thread from an incident channel. An `alerts-bot` message at 08:31 reports `deploy-lag` firing, and a fictional engineer, Priya Shah, acknowledges with "on it." She lists her investigation steps (error rate by release tag, a diff of the release against the previous one, canary results in the pipeline), then gives the root cause as "deploy lag on staging branch overnight." The fix is "auto-recovered; noted," and at `+11m` she closes with "metrics back to baseline. resolving."